When base quality recalibration (BQSR) fails during an nf-core/sarek run, the check recommended by Anthropic's Bio-Research plugin is whether known sites are available for the genome in use. For a non-standard reference, the plugin's sarek 3.7.1 reference advises leaving recalibration out of the run. That is done with a flag that is false by default and so must be passed explicitly, `--skip_bqsr`.